A vice president at a manufacturing company has approved moving to one agent that many departments will contribute to. He now has to decide who controls it and what upkeep it needs.

Anthropic's October 22, 2026 article "Building agents: When to fold subagents into your main agent loop" says the single agent loop design requires discipline. That means a carefully managed system prompt, skill and tool descriptions that trigger at the right times, and deliberate handling of context windows, memory, and note-taking. The descriptions matter because the agent sees only those short texts until a skill or tool is fully loaded. On ownership, Anthropic advises that one central team own end-to-end quality and the system prompt, and that it vet every new tool and eval (evaluation) before it ships. Keeping that team small helps iteration move quickly and lowers coordination cost across a large organization.